**How do I see which workspaces a telemetry destination covers?**

*I have a telemetry destination set up in my organization and want to pull its workspace list through the Claude API. Which endpoint does that?*

Use List Telemetry Destination Workspaces, a GET request to this path:

```
GET /v1/organizations/telemetry_destinations/{destination_id}/workspaces
```

Replace `{destination_id}` with the destination's ID, which starts with `tdst_`. The endpoint returns the workspaces on that destination's workspace list, with the newest entry first. Archived workspaces are included. If the destination's `workspaces.type` is `all`, it doesn't have a list, so the page comes back empty. The OpenTelemetry export guide explains more about choosing the workspaces of a destination.